Two failures after leaving self-hosted Claude Managed Agents 0.15.0 or earlier depend on how you deploy. On Docker Compose, a new stack that can't locate your custom Compose files or mounted files points to the earlier Compose paths, which need updating. On Kubernetes, `helm upgrade` fails when the sandbox values file doesn't name the server's Services, a requirement for deployments that set `egress.mode: gateway`.